Splitting storage across two buckets puts delivery at risk for a Claude Platform workspace with Enterprise Frontier Safeguards (EFS): Transcripts, which are readable copies of prompts and responses, and Safety Cases might never show up. An Admin API create request should therefore give the company's one bucket to both `safeguards_storage` and `transcripts_storage`. Go and C# code writes these as `SafeguardsStorage` and `TranscriptsStorage`, while PHP and Java code writes `safeguardsStorage` and `transcriptsStorage`.